# Rate card with notes: Claude Opus 5, Claude Fable 5.2 and fast mode

All figures are USD per million tokens.

| Item | Claude Opus 5 | Claude Fable 5.2 |
|---|---|---|
| Input | $5 | $8 |
| Output | $25 | $40 |
| Prompt cache read | $0.50 | $0.20 |
| Fast mode input | $10 | $16 |
| Fast mode output | $50 | $80 |

**Note 1: the direction of change.** Input and output cost more on Claude Fable 5.2, and cache reads cost less. Consider a month with 10 million input tokens, 2 million output tokens and 30 million cache-read tokens. Those three lines total $50 + $50 + $15 = $115 on Claude Opus 5 and $80 + $80 + $6 = $166 on Claude Fable 5.2, if token counts stay equal.

**Note 2: fast mode.** The same input and output volumes in fast mode come to $200 on Claude Opus 5 and $320 on Claude Fable 5.2, before any caching. Claude Mythos 5.2 in fast mode on the Claude API is billed at the Claude Fable 5.2 fast mode rates of $16 and $80.

**Note 3: Google Cloud.** Claude Fable 5.2 has fast mode on two offerings, Claude Models on Google Cloud (Anthropic managed) and Claude Models on Google Cloud (Google managed). Both turn it on with `speed: "fast"`. Prices on the Google managed offering are set by Google Cloud, so take those figures from its pricing.

**Note 4: Microsoft Foundry.** Claude in Microsoft Foundry supports Claude Fable 5.2 fast mode for deployments hosted on Anthropic. Fast traffic there goes to a `claude-fable-5-2-fast` deployment, a model ID of its own, and the request omits `speed`.